The Kubernetes option of Workload Identity Federation (WIF) on Claude Platform is meant for self-managed Kubernetes clusters. Its credential is the projected service account token, a token type native to the cluster. Workloads in such a cluster use that token to authenticate to the Claude API, which follows the general WIF model: a workload proves who it is with a short-lived identity token from an identity provider of your own.